**`poster`, the Write-holder**

`poster` is the Write-holder in the Month-End Closer managed-agent template, which Anthropic publishes in the anthropics/financial-services repository. Its tools are `Read`, `Write` and `Edit`. It has no connectors, and it does not touch the documents that the template treats as untrusted, which are supporting invoices and vendor statements. `poster` is the third tier of the template's three-tier isolation, after `ledger-reader` and `rollforward` / Orchestrator.